**Q: Most of my work lives in folders on my own machine. If unified Claude works in the cloud, is local access gone?**

Local access stays, under two conditions. In unified Claude, the Claude Enterprise experience that combines chat and Cowork, local folders and applications remain available through the Claude desktop app, and only if your organization allows it. To have Claude work with a folder on your computer, use the desktop app. Whether that access is permitted is your organization's decision.

Organizations using zero data retention for Claude Code, the HIPAA-ready configuration, or customer-managed encryption keys don't have unified Claude available to them yet.